Paying premium prices for quicker token output from Claude still leaves a request eligible for HIPAA readiness and for zero data retention, abbreviated ZDR. One caveat attaches to the second item: Covered Models are subject to restrictions on ZDR eligibility. The calls in scope are those made to `/v1/messages`, the Messages API endpoint, with `speed: "fast"` included. That setting turns on the feature called fast mode, which runs the same model with faster inference.